**Q: Summarizing my agent's history by hand in Python. Messages mix text, tool calls and tool output. How do I flatten them?**

Handle each content block by its type. The sample `demo_compact` function in the Claude Cookbook (published March 20, 2026) writes string content and `text` blocks as `[role] text`, `tool_use` blocks as `[role→tool] name(input)`, and `tool_result` blocks as `[tool_result]` plus the body:

```python
if bt == "text":
    lines.append(f"[{role}] {block['text']}")
elif bt == "tool_use":
    lines.append(f"[{role}→tool] {block['name']}({block.get('input', {})})")
elif bt == "tool_result":
    body = block.get("content", "")
    body = body if isinstance(body, str) else json.dumps(body)
    lines.append(f"[tool_result] {body[:200]}{'…' if len(body) > 200 else ''}")
```

Here `role` is the message's role and `bt` is the block's type. Non-string result bodies go through `json.dumps`. Each body is cut to its first 200 characters, so anything later in a tool result never reaches the summarizer.